**Reading a row that has a project but no tag value**

A row with a project ID and an empty tag value, in the Usage and Cost Analytics API's beta reports, represents usage that occurred while the project had no value for that tag. An upgraded project whose tags weren't copied is one example. To see nothing but rows without a tag value, filter for usage with no value. A recently changed tag may still appear with its previous value or with none, so check the report again later.